**Q: If I add up a skill's spend for the quarter, is that what we'd save by removing the skill?**

The addition is valid, but the result isn't a savings figure. Both monetary fields of the Claude API's Get Skill Usage endpoint, `estimated_overage_spend` and `attributed_list_price`, measure the requests or messages that involved the skill. They do not measure the skill's incremental cost, since the same request would still have cost something without the skill active. Both amounts are addable across days, and date-range rollup mode returns the window's sum for you, with `ending_date` exclusive:

```
GET /v1/organizations/analytics/skills?starting_date=2026-07-01&ending_date=2026-10-01
```

The endpoint is open to organizations on a Claude Enterprise plan and requires an API key with the `read:analytics` scope.